**I ran `docker compose up -d`, checked the logs right away, and got nothing back. Is my MCP tunnel broken?**

Probably you were just early. The containers need a few seconds to start, so empty output immediately after launch calls for a second try:

```bash
docker compose logs mcp-proxy | grep "route configured"
docker compose logs cloudflared | grep "Registered tunnel connection"
```

In the Docker Compose quickstart for MCP tunnels on Claude Platform (research preview), a healthy stack shows two things. The `mcp-proxy` logs hold a single `route configured` line, for the `echo` route that leads to the sample server. The `cloudflared` logs hold four `Registered tunnel connection` lines. Windows PowerShell users look for the same counts with `Select-String` in place of `grep`.